Replaying events to rebuild state is the design of a furniture maker's internal tool. Its developer hopes to derive from the Compliance API's Activity Feed which connectors the Claude Enterprise organization has barred from employee requests, and searches the events for a block flag.

No such flag exists. The `admin_connector_request_resolved` activity doesn't say whether a block was set or removed. Setting a block records a `decision` of `dismissed`, the same value as an ordinary denial. Removing a block on its own records `approved` with a `resolved_count` of `0`, meaning no waiting members were answered.

The current blocks come from `GET /v1/organizations/connector_request_blocks` in the Admin API's Connectors API. It is in beta for Claude Enterprise, unavailable with HIPAA readiness enabled, and needs `anthropic-beta: ce-connectors-2026-09-16`. A Compliance Access Key with `read:compliance_org_data` can read it while the Compliance API is on.